# Worked example: opening a pull request from a runner image that has no GitHub CLI

An operator runs a Claude Code self-hosted environment, a public beta feature on Team and Enterprise plans in which cloud sessions execute on runners inside the organization's network. The runners use Anthropic-managed git (`--use-anthropic-git-proxy`), and the image contains Claude Code v2.1.287 but not the GitHub CLI.

A session has pushed a fix to `my-branch` and needs a pull request into `main`. This setup meets the conditions under which Claude Code can provide a built-in `gh`: the image lacks the GitHub CLI, the runner uses Anthropic-managed git, and the version is v2.1.287 or later. Through it, Claude can open pull requests, comment, and read CI results.

The familiar `gh pr create` isn't available, because the built-in `gh` implements a single command, `gh api`, which calls GitHub's REST API. The equivalent request is:

```bash
gh api repos/{owner}/{repo}/pulls -f title='Fix' -f head='my-branch' -f base='main'
```

The braces are typed literally. The built-in `gh` substitutes the current repository's values for `{owner}` and `{repo}`.

Suppose that a later session on the same image finds no `gh` at all. Two checks are worth making:

1. **The session environment.** When `CLAUDE_CODE_DISABLE_NONESSENTIAL_TRAFFIC` is set there, Claude Code doesn't provide the built-in `gh`, which leaves the session without one.
2. **The runner's log.** Anthropic decides for each session whether Anthropic-managed git serves its `gh`. A session that gets it has `gh_path_shim=true` on its `[runner:session] governed git ACTIVE` line. A session that doesn't has no `gh`.